An error that names the credentials file can appear in Claude Desktop on 3P when it connects to Claude Models on Google Cloud (Anthropic managed), the Claude API operated by Anthropic and billed through Google Cloud. A credentials file is the authentication method in which an organization distributes a Google credentials file to its devices. For this error, check that the file exists at the named path on the device that is failing.